Promotional pricing on the Claude Team plan for scientists, Anthropic's discounted offer for academic and nonprofit research institutions, is reserved for verified research groups. It lasts 12 months, counted from the date of sign-up. The prices that Anthropic lists for the plan, $0 per month for Standard seats and $15 per month for Premium seats, do not include applicable tax, and Anthropic may change them at its discretion.